**`never matches · use Edit(...)` row in Claude Code**

This row appears below the startup banner in an interactive Claude Code session, from v2.1.305 on, for a deny or ask permission rule that puts a path on `Write`, `NotebookEdit`, `MultiEdit`, or `Glob`:

```text
⚠ Deny rule Write(docs/**) never matches · use Edit(docs/**)
```

File permission checks use only `Edit` and `Read` rules, which is why the rule never matches. An allow rule of the same shape gets no row. The full warning goes to the debug log.